**Doesn't Anthropic have to approve my server before anyone can use it?**

A colleague told me every MCP server goes through review first. I only want my own team to try ours in Claude this week.

**Answer:** Your colleague is describing the directory, where a server is published after Anthropic approves it. A custom connector skips that step. In Claude, a custom connector is an MCP (Model Context Protocol) server that a user or an organization Owner adds by entering its URL, with no review by Anthropic. For your team's trial, share the server's URL so that a user or your organization's Owner can add it as a custom connector.